**Q: A teammate told me the document-critique template labels feedback by severity, something like low, medium and high. Is that what the category tag is for?**

That isn't what the template shows. The document-critique template, one of the playground plugin's templates in Anthropic's claude-plugins-official repository, tags each suggestion by the kind of issue it raises. There are five categories: clarity, completeness, performance, accessibility and ux.

The tag is stored in the suggestion object's `category` field:

```javascript
category: "clarity",  // clarity, completeness, performance, accessibility, ux
```

In the template's sample data, the suggestion "The description is too long. Consider shortening." is tagged clarity. The category is separate from `status`, the field that records whether a suggestion is pending, approved or rejected.